Jonas edits technical manuals on an ultrawide monitor with his terminal stretched across it. When Claude explains something in Claude Code, each sentence travels from one edge of the screen to the other, and he keeps losing his place when his eyes return to the left. His workaround has been dragging the window narrower before asking a question and widening it again afterward.

What he sees is the default behavior: in a wide terminal, every line of prose in Claude's responses takes up the full window width. Claude Code has a setting that changes this, `maxProseWidth`. Once Jonas sets `maxProseWidth` in his Claude Code settings, the prose in responses wraps at a fixed number of columns instead of at the window edge. He can then leave the terminal at its full size and stop resizing it.